**Should my sandbox image include `/mnt/session/outputs` so the agent has somewhere to drop its results?**

That path belongs to Anthropic's cloud sandboxes. There, Claude Managed Agents (beta) puts an instruction in the session's system prompt that tells the agent to copy final deliverables to `/mnt/session/outputs`. A `self_hosted` environment has no such directory, and its system prompt omits the instruction, so by default nothing points the agent at that path.

On your own host, finished files remain in whatever location the agent wrote them to, which is typically under the worker's working directory. The worker, the process that claims sessions and runs their tools, does not upload them. For a predictable location, name a directory by its full path in your agent's system prompt, and make it one that the worker's file tools can write to.